**deposition-prep on ordering a deposition**

The deposition-prep skill in Anthropic's litigation-legal plugin advises leading with the strongest confrontation. It gives two reasons: the witness is freshest at the start, and the transcript's opening pages are the ones a judge or jury is most likely to see. For adverse witnesses, it says the tightest questions go in the tightest sequences and everything else is scaffolding. A rebuttal closing prepared after the deposition calls for stricter calibration still, because the tribunal remembers the first two minutes and the last two.